**The life of a saved request in connector sign-up with Claude**

When someone adds a connector and signs up with Claude (a beta service whose behavior can change), Claude sends an authorization request to the connector's authorization server. The server saves it, along with the current time, before sending its own sign-in request to `auth.claude.com`. Much of the outcome handling turns on whether that saved request should survive.

It survives detours. Suppose the person's email address matches an existing account and they must log in to that account first. The server keeps the request and asks for a new login. A login to the matching account links it, and the flow resumes at the permission screen, the page where the person allows Claude access. A login to some other account creates no link. Likewise, when the sign-in request returns `access_denied`, the request stays saved while the server shows its login page with a way to cancel. If the person cancels, the server redirects with `error=access_denied`.

The saved request also supplies the destination. Outcome redirects such as `error=access_denied` and `error=server_error` go to the `redirect_uri` from Claude's request and carry Claude's `state`. One exception is a callback whose `state` matches neither a saved request nor a flow that the product started, or whose `iss` is missing or wrong. That case goes to an error page on the product's own site.

The other exception is age. If the request was saved more than 30 minutes before the redirect, Claude refuses the redirect. The server then sends none and asks the person to connect again from Claude.